Putting a registered Google Cloud KMS key to work for a Claude Platform workspace is a one-way action, so choose the workspace and the key with care. Pick the workspace in the dropdown menu at the top of the Claude Console's Data retention page, choose the key, and click **Save**. Tick the confirmation checkbox and click **Confirm**, and **Workspace settings updated.** appears. The setting that holds this customer-managed encryption key (CMEK) choice is called **Encryption key**.